**Disabling Claude Code dynamic workflows org-wide when we use an LLM gateway**

*Admin here. I flipped the toggle on the admin page, so workflows are off for everyone, right? Some developers route traffic through a gateway.*

Not necessarily for those developers. There are two ways to turn dynamic workflows off across an organization: set `"disableWorkflows": true` in managed settings, or use the toggle on the Claude Code admin settings page at https://claude.ai/admin-settings/claude-code.

The gap concerns gateways. If the admin toggle or server-managed settings are all you rely on, workflows can still run in sessions where `ANTHROPIC_BASE_URL` points at an LLM gateway. Those gateway sessions need settings deployed beyond the toggle and server-managed settings, so don't count them as covered yet.